**I'm fairly new to running our Claude Enterprise account and a bit nervous. When Standard and Premium seats get replaced, do we end up in a fresh organization and have to rebuild everything?**

You stay in the organization and account you already have. When Anthropic converts Standard and Premium seats to Claude Enterprise seats, it doesn't create a new org. These items are left as they were:

- The organization ID and UUID
- Every user account and session
- SSO (single sign-on) and domain verification
- Conversations, projects and memories
- Compliance API access and its keys
- Admin roles and permissions
- Feature and capability toggles

Your team's chat history and projects remain available, and neither SSO nor the toggles need to be set up again.